An IT administrator at a recruiting agency keeps a written inventory of every action that add-ons to Claude can take, and he needs exact names for the one that manages the agency's automated phone callers. That add-on is the bolna connector, which links Claude to Bolna, a voice AI platform for phone-calling agents.

Its Claude marketplace listing shows nine tools:

```
create_agent
delete_agent
get_agent
get_execution
get_user_info
list_agent_executions
list_agents
list_batches
update_agent
```

The connector's write abilities are creating an agent, updating an agent's prompts and settings, and deleting an agent, which match `create_agent`, `update_agent` and `delete_agent`. Its read abilities cover agents and their details, call history, call details and transcripts, call batches, and account info with wallet balance. He can also record that the connector cannot place calls, start batches, purchase phone numbers, or spend balance.